**Q: I found Anthropic's recommended prompt snippets for Claude Opus 5.6, like the one that asks for progress updates. Should I paste them into my Claude Code setup too?**

You don't need to. The Claude Opus 5.6 prompting patterns are written for applications that call the Claude API directly, where you construct the request and write the system prompt yourself. Claude Code builds its own requests and prompts, so the snippets don't have to be added to Claude Code itself.

Put them in the code you ship instead. If your product sends its own API requests to `claude-opus-5-6` and you observe a behavior that one of the snippets addresses, add the text to that application's prompts.